A shopper types "Can you also change my delivery address?" while a furniture store's chat assistant on `claude-opus-5-6` is paused for a custom quote. The app queues the message until the quote finishes.

With async tools on the Claude Messages API, that pause is an unanswered call to the wait tool (`wait_20261101`). A user message ends the hold. The application answers the `wait` call and puts the user's text last in the same message, after any late results from running calls.

If a call stays running, Anthropic recommends adding a space and then this text to the end of the wait answer's `content`:

```text
If a message from the user follows that you have not answered and it needs a tool call, make that call now. Otherwise write your reply in a response with no call, even if you can only say that the work is still running. Do not call wait in that response.
```